`disabled_reason` is a read-only String attribute on each item of the `anthropic_beta_organization_webhooks` data source in the Anthropic Terraform provider. It explains why Anthropic disabled the webhook endpoint automatically. The attribute is an empty string in two cases: when the endpoint is enabled, and when you disabled the endpoint yourself. An empty value alone therefore does not show that deliveries are being sent, which is what the `state` attribute reports.